Bringing your own encryption key to Claude involves different steps depending on the cloud. With Claude Models on Google Cloud (Anthropic managed), the work is done in the Claude Console: register the key, verify it, attach it. With Claude Platform on AWS, you may use the Console or script it with the external-key endpoints, and attaching the key to a workspace is what validates it, because no separate validate call exists. Both flows configure CMEK (customer-managed encryption keys).